Renée is the IT administrator at a logistics company where eighty engineers are about to start using Claude Code. She wants them to sign in through the company's single sign-on (SSO), with company policy applied in front of the tool, on a server that her own team runs.

The Claude apps gateway fits this need. It is a self-hosted server for administrators who deploy SSO and policy in front of Claude Code, and the Claude Code CLI starts it with the `claude gateway` command.

The command requires the `--config` flag, which must point at a `gateway.yaml` file:

```bash
claude gateway --config gateway.yaml
```

Renée therefore prepares her `gateway.yaml` first and then passes its path to `--config` when she starts the server.